Delete Skill targets a skill by its ID in the Claude Platform Skills API, using the `DELETE` method on `/v1/skills/{id}`. With the example ID `skill_abc123`, the request is:

```
DELETE /v1/skills/skill_abc123
```

The path ends at the ID and names no version. The Skills API has one other `DELETE` operation, Delete Version, whose longer path `/v1/skills/{id}/versions/{version}` points at one version of a skill.